Yusuf, an engineer, reads his Monday post from Claude and sees a security summary due on Wednesday. He knows the work won't happen unless he reserves time for it, and his week tends to fill up while he switches apps to do that.

Claude Tag can block the time from the direct message (DM) where the post appeared. This needs Yusuf's calendar connector on his Claude account, the link that gives Claude access to his calendar. With it in place, he replies under Monday's post with something like, "Block two hours on Tuesday afternoon for the security summary." Claude creates the calendar event.

Claude creates an event when Yusuf asks, and only then. Listing a deadline as at risk in the Monday routine does not put anything on his calendar, so each block starts with a request from him.